# Role Intake in the job-post-builder Skill

Anthropic's Small Business plugin, published in the anthropics/knowledge-work-plugins GitHub repository, includes a hiring skill named job-post-builder. Its first step, Phase 1, is a role intake: the collection of everything that needs to be known about an open role before any research or writing starts.

## What the intake covers

The intake has ten fields:

1. Role title
2. Team and function
3. Key responsibilities
4. Must-have qualifications
5. Nice-to-have qualifications
6. Location and remote policy
7. Compensation range
8. Existing JD (job description) or template
9. Offer delivery preference
10. Interview process

The role title is the exact title that the user wants to post. Team and function covers who the hire reports to and works with. Location and remote policy records whether the job is on-site, hybrid or fully remote, with the location where it matters.

## How the fields are gathered

The skill's instructions shape the conversation in three ways. First, whatever is genuinely missing is requested in one grouped message rather than one question at a time. Second, when the user has already supplied most of the details, Claude is told to extract and confirm them instead of asking again. This applies to stated preferences as well, such as a user who has said "send it to DocuSign".

The third rule limits the first two. It reads: "Never guess at a field to avoid asking." The reason that the skill gives is cost: a wrong assumption about compensation or credentials costs more than a question does. Under these instructions, a field is either taken from what the user said and confirmed, or it is asked about.